Birdwatchers using a field-guide app ask about recent sightings, so its developer plans to let Claude search the web and read pages. The app's existing Claude API calls already run without their data being kept, and the developer wonders whether adding web access fits that setup.

That setup is Zero Data Retention (ZDR). Two server tools, which the API runs itself, are ZDR-eligible in their basic versions: web search as `web_search_20250305` and web fetch as `web_fetch_20250910`.

```json
[
  {"type": "web_search_20250305", "name": "web_search", "max_uses": 10},
  {"type": "web_fetch_20250910", "name": "web_fetch", "max_uses": 5}
]
```

One limit remains with web fetch. When Claude retrieves a page such as `https://example.com/sightings?region=north`, the publisher of that website might retain the parameters in the URL, even though the configuration is ZDR-eligible. The `_20260209` and later versions are a separate case: they are not ZDR-eligible by default.